# Assembly checklist: a raw-schema request in the Claude Java SDK

Use this list when a Java service needs structured outputs, meaning a Claude response that follows a JSON schema, and the schema isn't derived from a Java class. The running example pulls a city and an umbrella flag from a forecast.

- [ ] **Keywords added.** Start from `JsonOutputFormat.Schema.builder()` and call `putAdditionalProperty()` once per keyword. Each value goes inside `JsonValue.from(...)`. The method is general-purpose despite its name, and the keyword `additionalProperties` needs its own call with `false`.
- [ ] **Builders chained.** The schema goes into a `JsonOutputFormat`, that goes into an `OutputConfig`, and that goes into `MessageCreateParams`.
- [ ] **Request sent.** Get an `AnthropicClient` from `AnthropicOkHttpClient.fromEnv()` and call `client.messages().create(createParams)`.
- [ ] **JSON parsed.** Take the first text block as a `String`, then hand it to Jackson's `ObjectMapper`. Both `ObjectMapper` and `JsonNode` come from `com.fasterxml.jackson.databind`.

```java
AnthropicClient client = AnthropicOkHttpClient.fromEnv();

JsonOutputFormat.Schema schema = JsonOutputFormat.Schema.builder()
    .putAdditionalProperty("type", JsonValue.from("object"))
    .putAdditionalProperty("properties", JsonValue.from(Map.of(
        "city", Map.of("type", "string"),
        "umbrella", Map.of("type", "boolean"))))
    .putAdditionalProperty("required", JsonValue.from(List.of("city", "umbrella")))
    .putAdditionalProperty("additionalProperties", JsonValue.from(false))
    .build();

MessageCreateParams createParams = MessageCreateParams.builder()
    .model(Model.CLAUDE_OPUS_5_6)
    .maxTokens(1024)
    .outputConfig(OutputConfig.builder()
        .format(JsonOutputFormat.builder().schema(schema).build())
        .build())
    .addUserMessage("Forecast: heavy rain in Bergen all afternoon.")
    .build();

String json = client.messages().create(createParams).content().stream()
    .flatMap(contentBlock -> contentBlock.text().stream())
    .findFirst()
    .orElseThrow()
    .text();

JsonNode forecast = new ObjectMapper().readTree(json);
```

- [ ] **Bigger schema ahead?** This one is flat. `StructuredOutputsRawExample.java` in the `anthropics/anthropic-sdk-java` repository builds a nested schema with arrays and descriptions. It lives under `anthropic-java-example/src/main/java/com/anthropic/example/`.